**I maintain a TypeScript package that other teams run with their own API keys. What happens if the API won't accept message threads for one of them?**

By default, the `thread_unsupported_request` error reaches your code. The Messages API can refuse message threads (beta), for example for an organization with HIPAA readiness enabled. Create the Anthropic SDK thread helper with the value `"continue_unthreaded"`, and it sends that turn and all later ones without the `thread` field.

```typescript
import Anthropic from "@anthropic-ai/sdk";

const client = new Anthropic();
const thread = client.beta.messages.thread({
  model: "claude-opus-5-6",
  max_tokens: 16000,
  unsupportedRequestBehavior: "continue_unthreaded",
});
```

Watch the spelling if you copy from a Python sample. TypeScript uses `unsupportedRequestBehavior`, while Python writes `unsupported_request_behavior="continue_unthreaded"`.